**What's `compartment_id` for? It showed up when I created a Workspace and I never set it.**

`compartment_id` is part of the `BetaWorkspace` object that the Claude API's Create Workspace endpoint (`POST /v1/organizations/workspaces`) returns. It is a string that identifies the Workspace's encryption compartment.

You need it when you use a customer-managed encryption key (CMEK) in AWS KMS and that key isn't bound to a user profile. In that case, reference the `compartment_id` value in the condition of your KMS key policy, which scopes the key to this Workspace's compartment. The CMEK integration guide gives the required key configuration. For keys on GCP or Azure, Anthropic enforces the compartment binding automatically, so the value doesn't have to appear in your key configuration.